**Planned files first, then everything else**

Two questions come up after Claude Code finishes a task without supervision: what happened in the files it was supposed to change, and did it change anything else? Take them in that sequence. Go through the planned files at the start, and follow up with a search for edits that fall beyond the plan. Both answers come from reading the diff of the run yourself with `git diff`.